**Comparison: who can reach Claude's Explore, and under what conditions**

Explore, announced in the Claude changelog on December 9, 2026 under the title "Explore is now in beta", is a new page for finding artifacts that coworkers share and building on them. An artifact here means something like a dashboard or a calculator. The beta runs on web and desktop. Access depends on the plan, and a public Explore page follows rules of its own.

| Case | Who it covers | Condition |
|---|---|---|
| Team | Eligible Team plans, in beta | On by default |
| Enterprise | Eligible Enterprise plans, in beta | Off until an owner turns Explore on in Organization settings |
| Public Explore page | Anyone, without logging in | Not available in the EU or UK |

The two plan types differ in their default. An eligible Team plan starts with Explore already on. An eligible Enterprise plan starts with it off, and it stays off until an owner opens Organization settings and turns it on. In both cases the word "eligible" applies, since Anthropic describes the beta as being for eligible Team and Enterprise plans.

For the public page, the stated limit is regional. A visitor needs no login to browse it, but Anthropic says that the public page isn't available in the EU or UK.